Before connecting a cloud account for user profiles, a platform should find out whether that AWS account or Google Cloud project already holds access of its own from Anthropic, such as a data retention exemption. If it does, a question to the Anthropic account team comes first. Two risks explain the caution: the existing access can end as a result, and the platform has no self-service way to reverse the step. Both come with linking the account or project in the Verification Portal.